Telling a permissions problem apart from data that is empty or unavailable is part of troubleshooting analytics access through the Threads API. Automations.app's Claude marketplace plugin, Threads Insights - Automations.app, has a skill that makes this distinction and that also prepares authorized Threads API analytics access. That skill is called `threads-api-readiness`.